# Five Kinds of Marketing Claim

The marketing-claims-review skill, part of the product-legal plugin in Anthropic's claude-for-legal GitHub repository, divides marketing language into five categories: vague or subjective, specific factual, comparative, implied and absolute. The skill presents them as structural patterns for a reviewer to recognize. Recognizing a pattern does not settle the legal question. Whether a phrase is actionable turns on the rule currently operative in the applicable jurisdiction, the substantiation available and the audience, and the skill requires research on those points before any conclusion.

Vague or subjective claims assert something with no measurable content. "The best way to manage your projects", "You'll love it" and "Revolutionary" belong here. The skill does not treat them as automatically safe, because jurisdiction, context and audience decide whether they are actionable.

Specific factual claims are measurable and specific, and a reasonable person might rely on them. Each one calls for matching evidence. "50% faster than [competitor]" needs benchmark data, a disclosed methodology and a date. "Saves 5 hours per week" needs a study or customer data with the sample disclosed. "Trusted by 10,000 companies" needs a real count of companies that trust the product now, and cumulative signups do not qualify.

Comparative claims name a competitor or imply one.

Implied claims are never stated outright, yet a reasonable reader infers them. The skill notes that they often bear the same substantiation burden as express claims, and it directs research into how the applicable advertising regime treats them.

Absolute claims leave no room for error, since a single counter-example makes them false. The skill's fixes replace "Never goes down" with "99.9% uptime" backed by an SLA (service-level agreement) that defines it, "100% accurate" with a substantiated percentage tied to a benchmark, and "Always" or "Every" with "Typically" or "Most". Whether such qualifications cure the problem locally also needs research.